A mobile developer's project sets `"effortLevel": "medium"` in `.claude/settings.json` to keep token use down. Today she faces a hard memory leak and wants deeper reasoning for a single sitting. Her usual workaround is to edit the file and try to remember to revert it.

Claude Code has a per-session override. The `--effort` flag takes precedence over the `effortLevel` setting for one session, so the file stays as it is:

```bash
claude --effort xhigh
```

If the flag seems to change nothing, she should check her environment. The `CLAUDE_CODE_EFFORT_LEVEL` environment variable outranks both the flag and the setting. From strongest to weakest, the order is `CLAUDE_CODE_EFFORT_LEVEL`, then `--effort`, then the `effortLevel` key.